Quitting Claude Code while a subagent or workflow is still going would stop that work, so Claude Code warns you first. If you'd rather send the conversation to the background and get your shell back, the warning offers a choice equivalent to running `/background`, labeled `Move to background and exit`. With agent view (research preview) turned off, that choice is absent. The warning is the `Background work is running` dialog, shown for some kinds of background work.